Subpoena-triage, a skill in Anthropic's claude-for-legal litigation-legal plugin, tells Claude to tag every rule reference, case, statute and regulation in its output by origin. Research-connector citations get `[Westlaw]`, `[CourtListener]`, `[Trellis]`, `[Descrybe]` or the MCP tool name. The other tags are `[web search — verify]`, `[model knowledge — verify]` for citations recalled from training data, and `[user provided]`. According to the skill, `verify`-tagged citations carry higher fabrication risk and should be checked first. The tags must never be stripped or collapsed.